The cloud environment determines what the cloud threads of a Claude project can reach on the network. A cloud thread is a task that Claude runs as a Claude Code cloud session, started from the project's single ongoing conversation. To give those threads different network access, configure the cloud environment. The environment that a project uses appears under **Project settings > Environment**. Projects is a public beta feature on Pro, Max, Ultra, Team, and Enterprise plans.